A contractor is finishing a Zoom bot for a property management firm and writing the handover notes. The app runs fine with the default ports, and he wonders whether they need mentioning at all.

The Zoom Rivet multi-client pattern, in the Zoom plugin's rivet-sdk skill in Anthropic's knowledge-work-plugins repository, advises: "Keep ports unique and explicit in documentation and deployment configs."

Unique means that `ChatbotClient`, which handles chatbot commands, and `TeamChatClient`, which makes Team Chat API lookups, get different port numbers. The pattern gives each port its own job: chatbot events are subscribed to the chatbot port, and the Team Chat OAuth install flow is completed against the Team Chat port. Explicit means writing the numbers down. The code falls back to 4001 and 4002, so he can set `RIVET_CHATBOT_PORT` and `RIVET_TEAMCHAT_PORT` to two distinct values in the deployment config and list both in his notes.